**Claude Tag setting: `reply_mode`**

`reply_mode` sets how Claude takes part in a Slack channel, and the Claude API's beta Set Up Slack Channel request accepts four types:

- `automatic`: Claude reads along, joins in when it can help, and pauses on its own in quiet or busy channels.
- `mention_only`: Claude replies only when @-mentioned.
- `always_awake`: like `automatic`, but Claude never pauses on its own. It is available where enabled for the channel.
- `thread`: every new top-level message gets a reply in a thread under it. It is available where enabled for the channel, and only once Claude has been used there.

```json
{
  "slack": {"channel_id": "C0456EFGH", "workspace_id": "T0123ABCD"},
  "settings": {"reply_mode": {"type": "mention_only"}}
}
```